Whether an ID is already in hand decides which lookup to use for Claude Managed Agents environments. A setup script that has no ID stored can ask for the list of environments, while code holding an `env_...` value can fetch exactly that one. In Ruby, under the SDK's beta namespace, the first case is `client.beta.environments.list` and the second is `client.beta.environments.retrieve`:

```ruby
# All environments
environments = client.beta.environments.list

# One environment, by ID
env = client.beta.environments.retrieve(environment.id)
```